**Sensitivity label blocking: direct uploads and copied text**

Sensitivity label blocking, in beta for Claude Enterprise plans, stops Claude from working with content that has chosen Microsoft Purview labels, but it doesn't check files given to Claude directly, outside the Microsoft 365 connector. That means files attached in chat, projects, or Cowork, along with local files in Cowork. Pasted, typed, or quoted text isn't checked either. Examples are text copied from a blocked document, and an unlabeled reply, forward, or draft that quotes a blocked email.